**Exercises: diagnose the self-hosted Claude Managed Agents Compose stack**

Each exercise describes the development Docker Compose stack: a server, a PostgreSQL database, and workers that run sessions' sandbox containers.

**Exercise 1.** The workers are running and `docker ps --filter label=cma-server.sandbox` lists 10 containers. A new session's tool call doesn't finish. Why?

*Answer.* The stack has 10 workers, each limited to one session's container at a time. All are taken, so the new session's tool calls wait for one to become free.

**Exercise 2.** The agent replies and a tool call hangs. What is the other known cause, and where is it confirmed?

*Answer.* No worker may be polling the environment. The workers' log, `docker compose logs sandbox`, is the place to check.

**Exercise 3.** The readiness check returns `not_ready`. What do you look for, and what can it mean?

*Answer.* Find the check in the `failed` state. For `upstream`, the Claude API turned down your Claude API key. For `database`, the server's login was rejected, perhaps because of a wrong password, or an open connection to the database broke.

**Exercise 4.** The `database` check failed, and `docker compose logs -f cma-server` shows no rejected login and no broken connection. What comes next?

*Answer.* Verify that the server is able to reach the database.

**Exercise 5.** Name the log for a server that never comes up, and the log for turns that all fail.

*Answer.* Read `docker compose logs migrate` for the first. Read `docker compose logs -f cma-server` for the second, and also when readiness stays `degraded`.